Checking how a video moves before spending a render on it costs nothing when the video is made from a template through Claude and Orshot: motion previews are free. The finished output is true video, in Orshot's words, with animations and transitions set per element and a soundtrack drawn from the brand kit that holds the user's brand assets. Claude gets these video features through the Orshot connector in the Claude marketplace.